**I launched a Claude Code cloud session from my project folder, and Claude can't find the three commits I made this morning. Doesn't it copy my folder?**

Usually it doesn't. When you start a cloud session from the terminal, the cloud VM clones your current directory's GitHub remote at your current branch. Your local checkout isn't copied, so uncommitted changes and commits you haven't pushed stay on your machine. Push first, then start the session.

One exception applies: if the repository has no git remote, or the Claude GitHub App isn't installed on it, Claude Code uploads your local repository instead. For a repo with a GitHub remote and the app installed, the session sees only what's been pushed.